A sales enablement lead is writing training notes for new reps. She wants background on how target lists get built with the team's Common Room setup: which kinds of filters exist, how results get ordered, and how companies new to the workspace differ from ones already in it.

The prospect skill in the Common Room plugin, part of Anthropic's knowledge-work-plugins GitHub repository, points to a reference file for this: `references/prospect-guide.md`. It covers four topics: filter types, signal-based sorting, object type distinctions and list-building strategies. The skill itself distinguishes two object types, `ProspectorCompany` for companies not yet in Common Room and `Organization` for companies already in the workspace, and it sorts results by signal strength or fit score where available, not alphabetically.